Ten accounts per cloud is the default number that an organization can link so that its Anthropic programs apply where it uses Claude. The count applies to each cloud separately: AWS accounts, Google Cloud projects, and Azure subscriptions. When organizations are linked together in the Verification Portal, they draw on one shared allowance. Past the 10, the portal says "Account limit reached".